**Q: I set up an advisor model in Claude Code. What triggers it? Does it fire every few turns, or after a certain number of errors?**

No counter or fixed rule triggers it. The advisor tool is a deprecated Claude Code feature that lets your main model consult a second, typically stronger model, and the main model chooses when to make that call. With a supported main model (Fable, Opus 4.6 or later, Sonnet 4.6 or later, Haiku 4.5, or Haiku 5.5), Claude tends to consult at three moments: before it commits to an approach, when the same error keeps coming back, and before it declares the task done. These are tendencies, not guarantees, because the timing is model-driven. The advisor turns off in January 2027 unless you set `CLAUDE_CODE_ENABLE_DEPRECATED_ADVISOR=1` on Claude Code v2.1.353 or later.